**Friendly greeting added, continue request lost**

A meal-planning app runs each user's chat as a message thread (an append-only conversation that the Claude API stores). When threshold compaction (beta, `compact-2026-01-12`) summarized a long chat, the developer opened a new thread with one assistant message that held both the summary and "Let's pick up where we left off!" The call succeeded, but the next continue request returned a 404 error.

The layout decides whether the API stores the request. The `compaction` block belongs in an `assistant` message with no messages before it, and the request must not end with an `assistant` message that contains anything besides the block. Otherwise the API might serve the request without storing it. This `messages` value works for the create request:

```json
"messages": [
  {
    "role": "assistant",
    "content": [
      { "type": "compaction", "content": "Summary: the user wants vegetarian dinners for four." }
    ]
  }
]
```

Recent turns can follow that message, provided the request ends with a `user` message.